**`platform: gke` in the cma-dispatcher chart**

`platform: gke` is the chart setting that adds the direct path's permissions to the Kubernetes Role of Anthropic's `cma-dispatcher`, the process that gives CMA sessions their sandbox pods. The chart's Role carries the grants for the claim path (`-claim-mode sandbox_claim`), and only this setting adds the grants for the direct path (`-claim-mode direct`), such as create on `secrets`. As a result, upstream installs never hold verbs that they do not use.